Lower effort levels are the preferred cost control for Claude Opus 5, ahead of disabling thinking. Effort is the Claude API parameter that governs how much the model thinks. For most tasks, thinking enabled at `low` effort performs better than thinking disabled at similar cost. Keeping thinking on and reducing effort is also the primary mitigation for two artifacts that occasionally appear in visible output when thinking is off: tool calls written as plain text, and internal XML tags.